`@JsonClassDescription` and `@JsonPropertyDescription` are the two annotations that add descriptive text to a tool's JSON schema in the Anthropic Java SDK. A tool class is a Java class from which the SDK derives that schema. The first annotation goes on the class and details when and how to use the tool. The second supplies a detailed description of one tool parameter.

```java
@JsonClassDescription("Get the weather in a given location")
static class GetWeather {

    @JsonPropertyDescription("The city and state, e.g. San Francisco, CA")
    public String location;
}
```

Both are imported from `com.fasterxml.jackson.annotation`.